On his first week with access to Claude, a paralegal faces a stack of nondisclosure agreements to sort and a supplier contract to go through. He learns best by following instructions in order and wants something that walks him through each task.

The legal tutorials on Claude.com are written for this. Anthropic lists them among the resources in its guide "Claude for the legal industry" and describes them as step-by-step guides. Their topics include contract review, NDA triage, legal research workflows, and installing the legal plugins, and the guide notes that they cover more besides. For his pile of agreements, the material on NDA triage is the match, and the supplier contract falls under contract review. If his team later asks him to set up the legal plugins, the tutorials cover that installation too.